"What does this line do?" asks a reviewer on a pull request for a comic book price guide. The change touches the part of the Claude Messages API request that lets Claude look up recent sales online, and it adds one setting to a `web_search_20260209` tool:

```json
"allowed_callers": ["direct"]
```

The line turns off dynamic filtering in Claude's web search tool. With dynamic filtering, Claude writes and runs code that filters search results before they reach the context window. It is available in `web_search_20260209` and later versions, on Claude 4.6 and later models and Claude Mythos Preview.

The setting also relates to data handling. Those tool versions are by default not eligible for Legacy ZDR, EFS ZDR or HIPAA readiness (ZDR means zero data retention), and their use of dynamic filtering is the cause. The setting belongs on the web search tool definition itself.